**One shared header breaks half the reads**

A developer on a game-moderation team wrote an HTTP wrapper that attaches the same headers to every call. His organization is on Claude Platform and holds a key that can read flagged messages sent with a user profile. With the profile header always on, some reads return 404; with it always off, different reads return 404.

The Safety Cases API (beta), which reads the flagged messages in the cases Anthropic sends an organization, needs the `anthropic-user-profile-id` header decided per message when such a key is used:

| Message | Header | What returns 404 |
| --- | --- | --- |
| Sent with a user profile | Send that profile's ID | No ID, or another profile's ID |
| Any other message | Omit it | Sending an ID |

The fix is to move the header out of the wrapper's defaults and set it on each read, using the ID of the profile that the message was sent with.